**Progress updates: prompt for them on Claude Opus 5.6**

Progress updates are something Claude Opus 5.6 writes by itself during long agentic tasks. This matters for Messages API code built for Claude Opus 4.6, 4.5 or 4.1 that forces status messages on a schedule, for example after every three tool calls. When migrating such code, remove the forced schedule and prompt for progress updates instead.